**How do I switch between "busiest hours first" and "chronological" on Claude's usage analytics endpoint?**

Change `order_by`. In the beta Usage and Cost Analytics API, `time_bucket_width` only splits rows into UTC buckets. The rows remain ranked by the `order_by` metric across the whole range, largest first, and `order=asc` reverses that ranking. On the usage endpoint the default metric is `total_tokens`, so this puts the biggest hourly rows first:

```text
time_bucket_width=1h
```

For chronological output, add `order_by=time`. Rows then arrive one bucket after another, newest first by default. This query starts with the oldest hour:

```text
time_bucket_width=1h&order_by=time&order=asc
```

Within each bucket, the largest rows come first.